Seasonal staff join and leave an airline catering company all summer, and a small service adds them to access groups in its Claude Enterprise organization. After each add, the service logs which group the person joined. Lately that log entry is empty, though the person does land in the right group.

The response field was replaced. On API version `2026-10-21`, the default in newer SDK and `ant` CLI releases, the endpoints for members of RBAC (role-based access control) groups return the group's identifier as `rbac_group_id`. The old `group_id` field is gone from those responses, and nothing raises an error about it. This holds for all three operations: listing, adding and removing members. In Python, on the parsed JSON:

```python
joined = member["rbac_group_id"]   # was member["group_id"]
```

The developer makes the same edit in the code that handles removals and listings.